A baker lists her holiday pies on a web page and takes requests by phone. She would like customers to order through a form, and she doesn't want to retype the whole menu.

The `create-form` skill in Form Creator, a Jotform plugin in the Claude marketplace, fits her request. Its listing says the skill creates a new form, survey, registration, RSVP, feedback or order form, or a quiz. It can start from any of three inputs: a description, an uploaded file or a web page. The baker could point to her menu page and ask for an order form, or upload a file with the menu, or describe the form in her own words.

The same skill can also copy or import an existing form, which gives her another starting point next season.